**Q:** My `billing_policy` call is the first one I'm writing for linked billing on the Claude API. Which beta flag goes with it, and do my other requests have to change too?

**A:** Send the beta header value `user-profiles-billing-2026-10-01` on that call. Linked billing, part of Claude Platform OAuth, is in beta on the Claude API, and that value is its beta header. The requirement is narrow: a request needs the header only when it sends `billing_policy`. Requests that don't include `billing_policy` don't need it, so you can leave them as they are. Because this is a beta, endpoints, parameters and behavior can change, so keep the header value somewhere easy to update.